`stream.get_final_message()` in the Python SDK returns the final accumulated message from a streamed Claude Messages API response. With threshold compaction enabled (automatic summarization at a token threshold, in beta), appending that message's content as an assistant turn ensures that any `compaction` block is passed back on later requests, which the API requires to continue with the shortened prompt.

```python
with client.beta.messages.stream(
    betas=["compact-2026-01-12"],
    model="claude-opus-5-6",
    max_tokens=16000,
    messages=messages,
    context_management={"edits": [{"type": "compact_20260112"}]},
) as stream:
    message = stream.get_final_message()
    messages.append({"role": "assistant", "content": message.content})
```